**Which date starts the deprecation clock**

Chiara, a release coordinator for a Model Context Protocol (MCP) client, sees that a proposal to retire a feature was finalized in March. She sets a calendar reminder for the following March labeled "could be gone".

Her reminder starts from the wrong event. Under the MCP feature lifecycle policy, a feature becomes Deprecated when the specification revision carrying the deprecation edits is released as Current. The minimum deprecation window, the months that the feature must remain Deprecated, is counted from that release. The date on which the deprecation Specification Enhancement Proposal (SEP) reaches Final does not start the count.

Suppose that the revision is released as Current in June and the SEP specifies twelve months. The window then elapses the next June, and the earliest removal is the first revision released as Current on or after that point.